Some role grants in a project that uses Claude Models on Google Cloud (Anthropic managed) belong to neither a person nor an application of yours, and they have to be left alone. Taking them away makes the product stop working in the project. They are held by an identity that was created for the project when `claude.googleapis.com` was enabled: the project's service agent.